An inventory-forecasting service already calls Claude through Google's Agent Platform. Its developer tries the Anthropic-operated offering with the same sign-in and expects the earlier permissions to carry over.

The credentials are shared, but the permissions are not. Claude Models on Google Cloud (Anthropic managed) and Claude Models on Google Cloud (Google managed) both accept Google Cloud credentials, including Application Default Credentials. Access to each offering is granted separately, through its own IAM roles, the Google Cloud roles that grant access.

The Google managed offering uses Agent Platform IAM roles, which is what the forecasting service holds today. The Anthropic managed offering has three roles of its own:

```text
roles/claude.admin
roles/claude.user
roles/claude.viewer
```

To use the Anthropic managed offering, the developer keeps the Google Cloud credentials and has access granted through these `roles/claude` roles. A service that calls both offerings needs a grant for each.